Early April was when Anthropic said a preview of the full agenda for its 2026 developer conference would appear. Ahead of that preview, the company stated that the lineup of technical sessions and talks had been expanded, drawing on its own engineers and on developers who ship with Claude at startups and enterprises. The conference was Code with Claude.